All a subtitle-polishing script wants is the rewritten caption text, but its loop spends most of its lines deciding which events to ignore:

```typescript
for await (const event of stream) {
  if (
    event.type === "content_block_delta" &&
    event.delta.type === "text_delta"
  ) {
    process.stdout.write(event.delta.text);
  }
}
```

This code is valid for the Claude API's TypeScript SDK, where `content_block_delta` is the event carrying each incremental content update. It is also the more laborious route. The stream returned by `client.messages.stream()` has a `text` event that provides just the delta string, the new fragment of text with no event object around it:

```typescript
stream.on("text", (delta) => process.stdout.write(delta));
await stream.finalMessage();
```

Both versions print the same captions. The manual loop remains useful when a program also handles other delta types such as `thinking_delta`, which this script does not.